The attribute `multiagent.multiagent_20261001.subagents.enabled.inline_agents` belongs to `anthropic_beta_agent`, the resource that the Anthropic Terraform provider (public beta) uses for a Claude Managed Agents agent. It controls whether the agent can define inline agents when it spawns session threads. The default is enabled. Removing the attribute from the configuration keeps the current value, so deleting the line below leaves inline agents disabled.

```terraform
multiagent = {
  multiagent_20261001 = {
    subagents = {
      enabled = {
        inline_agents = { disabled = {} }
      }
    }
  }
}
```